The right moment to declare the wait tool (`wait_20261101`) is the first request of the conversation, and it then stays on every later request that sends `tools`. Claude calls this tool to wait for slow results under async tools on the Claude Messages API, which Claude Opus 4.8 and newer models support. Adding the entry partway through changes `tools`, and that change invalidates the prompt cache and can affect earlier thinking blocks. Early declaration has one consequence: Claude can call `wait` even with no call running, so your application must be ready to answer.

```json
{ "type": "wait_20261101", "name": "wait" }
```